**Q: On Claude Models on Google Cloud (Anthropic managed), I made two workspaces in one project, "research" and "support". Can I give someone an IAM role for only the research files?**

Not through those workspaces. On Claude Models on Google Cloud (Anthropic managed), Google Cloud's IAM controls access to workspaces, and an IAM role applies to every workspace in the Google Cloud project. A role granted in your project therefore covers both "research" and "support". Workspaces inside one project don't limit who can read, use, or manage their resources, and that includes files uploaded through the Files API. Keep this in mind for multitenant designs too: two tenants' workspaces in the same project aren't separated from each other by the workspace split.